# Review: a team runbook for Claude Code background sessions

The runbook under review covers background sessions, which Claude Code manages through agent view (`claude agents`, research preview). The team has moved to v2.1.268.

```text
1. Windows: if every start fails, delete ~/.claude/daemon.lock
2. During an npm update, opening a session gives up after ten seconds
3. claude --resume <session-id> --bg      (always makes a new ID)
4. If a hook blocks a delete, retrying is pointless
```

**Line 1.** This workaround dates from before v2.1.257, when a stale lock made each background service start fail with `exited before it became reachable`. That release began replacing a `daemon.lock` written before the last boot, or one whose recorded process ID now belongs to a different process.

**Line 2.** Out of date. Version 2.1.257 raised the wait to up to two minutes when another Claude Code process is downloading an npm update, after which it fails with `Claude Code is being updated by npm on this machine`. The ten-second cutoff and `Couldn't start the background service` describe earlier versions.

**Line 3.** The remark is wrong since v2.1.257. The command can continue the session under its own ID. When it starts a copy under a new ID, a `note:` line explains why. Add that `--continue`, a bare `--resume`, and `--resume` with a name or path start a copy with that note.

**Line 4.** Version 2.1.268 let a second delete remove the directory after git or a `WorktreeRemove` hook failed, from agent view or with:

```bash
claude rm <id> --force-remove-worktree <worktree-id>
```

State its v2.1.268 limits: a linked worktree under the repository's `.claude/worktrees/`, no uncommitted changes to tracked files, no nested repository inside, and no other session's record naming it.